Building an internal lookup tool, a web developer wants to pass a customer number to a query as a separate value instead of gluing it into the SQL text. Later she will need to pass a list of numbers too.

BigQuery query parameters do this, and the bigquery-api skill in claude-tag-plugins shows their form. With `parameterMode` set to `NAMED`, each entry in `queryParameters` has a name, a type and a value:

```json
"parameterMode": "NAMED",
"queryParameters": [
  {"name": "x", "parameterType": {"type": "INT64"}, "parameterValue": {"value": "42"}}
]
```

The value `"42"` is quoted even though the type is `INT64`.

Arrays and structs use different keys. Their types are declared with `parameterType.arrayType` or `parameterType.structTypes`, and their contents go in `parameterValue.arrayValues` or `parameterValue.structValues`. Her list of numbers would use the two array keys.